**The Anthropic Rust SDK and the tool runner**

The Rust SDK doesn't include a tool runner. The tool runner is the beta helper that runs tools when Claude calls them, handles the request/response cycle and manages conversation state, and it ships in the Python, TypeScript, C#, Go, Java, PHP and Ruby SDKs. Rust programs that use tools with Claude rely on the manual loop instead, where the application handles tool calls and tool results itself.